**Q: I'm new to MCP servers. Mine exposes some admin actions. Does the protocol have a way to keep random people out, and do I need a particular identity vendor?**

A: The Model Context Protocol (MCP) has authorization for this purpose. It secures the sensitive resources and operations that an MCP server exposes, so a server that handles user data or administrative actions lets only permitted users reach its endpoints.

You don't need a particular vendor. MCP authorization follows OAuth 2.1 and works with any authorization or identity system that meets its requirements, which the MCP Authorization specification lists in full. The OAuth flow is for servers on HTTP-based transports. A server that uses the stdio transport should retrieve credentials from the environment instead.